**Q: I assumed the executive summary from the Operations plugin's status-report skill would run a full page, with project health given as a percentage. Is that how it works?**

No on both points. In the template used by the status-report skill in Anthropic's Operations plugin, the Executive Summary is a 3-4 sentence overview. It covers what is on track, what needs attention, and the key wins. Health is expressed as one of three colors under the Overall Status heading: green means On Track, yellow means At Risk, and red means Off Track. The template shows the two parts like this:

```markdown
### Executive Summary
[3-4 sentence overview — what's on track, what needs attention, key wins]

### Overall Status: 🟢 On Track / 🟡 At Risk / 🔴 Off Track
```